**Signing in before a scripted run**

Every night, a script on Diego's build machine is supposed to have Claude summarize new error reports from his team's monitoring service. The script calls `claude -p`, nobody is at the keyboard when it fires, and the monitoring service requires an account login.

Claude Code reaches that service as a remote MCP (Model Context Protocol) server secured with OAuth 2.0. For a `claude -p` run, and equally for an Agent SDK run, the sign-in must happen on the same machine before the run starts. Logging in from his laptop is therefore not the step Diego needs. On the build machine itself, he signs in ahead of time, either with `/mcp` in an interactive session or from the shell:

```bash
claude mcp login sentry
```

Here `sentry` is the name of his configured server. Once that is done, he starts the script.